`drop_block_probe.py` is a Python 3 script for the Claude API's preserved-thinking check, which requires a replayed `thinking` block to match the conversation that produced it on models such as Claude Fable 5.1. The script replays a captured conversation with the preserved-thinking controls turned on and records what the API dropped and why, both per turn and per conversation. Its `--self-test` option sends three requests to prove that the check is running, and it exits non-zero when the check is not running.